**Q: No tokens are configured for my agent, so even a malicious document couldn't get data pushed out through an allowed host. Am I missing something?**

You are. A Claude Managed Agents (beta) environment grants network access by host, not by operation. Once a host is allowed, the sandbox can send it uploads, such as `git push` and package publishing, as well as reads.

Having no token of your own doesn't close that path. The sandbox can use any credential that a command supplies, even one that someone hid in text the agent reads. A prompt injection, meaning planted instructions in such text, could use any host the sandbox can reach to copy files out of it. Keep `allowed_hosts` to hosts you operate or trust.